An operations lead at a design agency has packaged her proposal-writing process so that Claude follows the agency's steps and uses its terminology. Colleagues have noticed, and she now sends instructions to each person who asks. Several of them have ended up with slightly different versions.

In Claude Cowork, where Claude carries out multi-step work on files, folders, and apps, skills for recurring processes can be bundled into a plugin. Team plugins can be shared through the organization's marketplace, which is the route that fits her goal. She bundles the proposal skills into a plugin and shares it through the agency's marketplace in place of the one-off messages. Since colleagues will rely on these skills, she should validate them with evals before sharing. The Claude Academy course "Introduction to Claude Cowork" teaches both validating skills and sharing team plugins.